# Case study: two permission checks on the Microsoft 365 connector

Tomás is an Owner of a Claude Enterprise organization and isn't a Microsoft administrator. Team and Enterprise plans let Claude check which Microsoft permissions the tenant (the organization in Microsoft Entra) has approved for the Microsoft 365 connector. The check is meant for two moments: after setup, and when a tool fails with a permission error. Tomás meets both.

**After setup.** He opens **Organization settings > Connectors**, selects **See details** from the **Microsoft 365** row's menu, and, because he sees tabs, opens the one named **Tools** or **Configuration**. The check can't run, since the tenant hasn't approved the connector yet. Claude offers **Approve in Microsoft Entra** and **Copy link**. Tomás copies the link, which covers both of the connector's apps, and sends it to his Microsoft administrator. After the approval he selects **Test permissions**, signs in with his work account when a Microsoft window opens, and sees **All permissions approved**, meaning the listed tools have the permissions they need.

**After an error.** Later, a member reports a permission error and says reconnecting changed nothing. That fits a permission Anthropic has added to the connector: the feature that needs it fails until the tenant approves it, the way listing teams fails without `Team.ReadBasic.All`. Microsoft doesn't show a consent screen again after the tenant has approved the connector, so a reconnect can't add it.

Tomás tests again, and this time tools are missing permissions. **Fix tool permissions** opens; if it hadn't, he would have selected **Review errors**. He keeps the tools the team wants, sets the rest to **Blocked**, and selects **Continue**. Blocking all of them would have ended with **Done**. He then uses **Copy link** to reach his administrator.